Java code that calls `.inputTokensTrigger(N)` on a context editing edit builder is using a method that the Claude API Java SDK does not have. Setting the trigger takes two steps: construct the trigger object first, then give it to the edit's builder. The class to construct is `BetaInputTokensTrigger`. Context editing is in beta, so the finished request, configured with `BetaContextManagementConfig`, is sent through `client.beta().messages()`.